**Where quotes go in a Ruby schema for Claude structured outputs**

A Ruby developer typing out a JSON schema for Claude can leave the left side of each pair unquoted and keep quotes for text on the right. Type names such as `"string"` and `"boolean"` are strings, the list of mandatory fields is an array of strings, and the switch that closes an object to extra fields is a bare `false`. The unquoted left sides are symbol keys, which the Claude Ruby SDK accepts in a raw schema hash. A field name therefore appears as a symbol under `properties:` and as a string in `required:`.

```ruby
properties: { plan_interest: { type: "string" } },
required: ["plan_interest"],
additionalProperties: false
```